**Does Claude Opus 4.8 have a standard answer length? I'm laying out a chat UI and want to know how much text to expect.**

It has no fixed default verbosity. Claude Opus 4.8 estimates how complex the task is and sizes its response to match that estimate. In practice, a simple lookup, like asking what a term means, usually gets a shorter answer, while an open-ended request for analysis, like weighing two system designs against each other, usually gets a much longer one. Plan your layout for both cases. If your interface depends on a particular length or style, you might need to tune your prompt to ask for it.